To see a change working in the application itself, a Claude Code user can call a built-in skill that builds the application, runs it and observes the changes. That skill is /verify. When the aim is instead to hold each change to a written markdown spec kept in the repo, with the skill looking to fix any violations, the approach is called spec validation.